A subscription meal-planning app lets customers cancel and leave for good. Priya, the backend developer, has wired up removal of the customer's row in her own database, but the matching record her team created on Anthropic's side is still there, and she wants one call that removes it.

The Claude API has an endpoint for this, called Delete User Profile. It uses the HTTP method DELETE on the path `/v1/user_profiles/{user_profile_id}`, and each request removes one user profile, the one whose ID fills the placeholder. For a hundred departed customers, Priya's job would make a hundred requests, one per ID. She should make sure her app has stopped sending a profile's ID before she deletes that profile.

```
DELETE /v1/user_profiles/{user_profile_id}
```